Cross-system reporting and analysis needs data from more than one tool in the same place. For legal teams working in Claude, one route is to set matter and contract records beside information from other connected systems, such as a CRM or an HR platform. LawVu, a legal operating system for in-house teams, describes this use on its Claude marketplace page.